**Q: What exactly counts as a control "deficiency," and how do I judge one once I've found it?**

The audit-support skill in Anthropic's finance plugin says that a deficiency in internal control exists when a control's design or operation does not allow management or employees, in the normal course of performing their assigned functions, to prevent or detect misstatements on a timely basis. The fault can therefore lie in how the control is designed or in how it operates.

For evaluation in SOX testing, the skill poses three questions. How likely is it that the control failure could result in a misstatement? What is the magnitude of the potential misstatement? Does a compensating control mitigate the deficiency? Qualified financial professionals should review the resulting assessment.